**Our controller asked me what else is in the Datarails FinanceOS toolset for Claude, apart from the tools that pull and aggregate data. Can you give me the names?**

Besides its data, aggregation, distinct-value and profiling tools, the Datarails FinanceOS connector lists eight more:

```
get_currency_rates
list_xl_functions
list_filebox
list_company_profile_sections
get_company_profile_sections
get_org_users
get_connector_status
get_workflow_guide
```

Several names line up with capabilities in the connector's listing on Claude's plugin marketplace, which mentions looking up FX (foreign exchange) rates and DR.GET Excel functions, and browsing the company profile, filebox and org structure. The company profile has two tools, a `list_` one and a `get_` one. The last two names refer to the connector's status and a workflow guide.